**Say Claude Sonnet 4.6 thinks for 2,000 tokens on turn 1 of a Claude API chat, and I send the full history back each time. How are those tokens treated on turns 2 and 3?**

As ordinary input. Claude Sonnet 4.6 keeps previous thinking blocks by default, so the sequence goes like this:

- **Turn 1:** the 2,000 tokens are billed as output tokens, once, at generation.
- **Turns 2 and 3:** the kept block is part of each request's input. It occupies the context window and is billed as input tokens, like the rest of the conversation history.

This pattern applies to any Claude model that keeps earlier thinking, such as Claude Opus 4.5 or Claude Haiku 5.5.